Files API uploads, code execution containers, Claude Managed Agents sessions and Batch API results share a trait: each is data that a Claude Platform feature keeps for its own use. Such data sits outside Anthropic's beta Zero Data Retention offering with customer-owned storage, even if a Messages API request is what involved the feature. The Messages API requests themselves are covered, whichever model they target, as long as the workspace is configured for that offering, Enterprise Frontier Safeguards (EFS).